Music-theory drills in a piano practice app need an answer key with one letter per question. Reasoning that a letter is tiny, the developer caps `claude-opus-5-6` at one token and finds the letter missing.

This model has thinking on by default in the Claude Messages API, and thinking tokens count toward `max_tokens` (`maxTokens` in Java and PHP, `MaxTokens` in C# and Go). A limit such as `1024` leaves room for it. Brevity comes from the system prompt, since the model rejects a prefill, meaning a final `assistant` message for Claude to continue. The prompt tells Claude to reason in its thinking and reply with the plain-text letter alone. In Python:

```python
message = anthropic.Anthropic().messages.create(
    model="claude-opus-5-6",
    max_tokens=1024,
    system="Work it out in your thinking first. Reply with only the correct letter, in plain text with no Markdown.",
    messages=[
        {"role": "user", "content": "Sharps in D major? (A) one, (B) two, (C) three"}
    ],
)
```

The instruction isn't a guarantee, so check the returned text.